**Q: I read my Bedrock agent through Terraform and one custom tool has no permission policy at all. I take it that means it falls back to `always_ask`?**

It means `always_allow`, not `always_ask`. In the Anthropic Terraform provider's `anthropic_beta_bedrock_agent` data source, which describes a Managed Agents agent on Amazon Bedrock, `tools.custom.permission_policy` is the permission policy for a custom tool. The attribute can be absent when none was set, and an absent policy means `always_allow`. The policy's three read-only nested attributes are `always_allow`, `always_ask` and `auto`. If you are sorting an agent's custom tools by policy, count a tool with no `permission_policy` among the `always_allow` ones.